Goals, swarms, personas and insights each appear in the names of tools Claude can use on a user's MCPJam projects. For goals there are `create_goal`, `archive_goal` and `cancel_goal_run`; for swarms, `create_swarm` and `archive_swarm`; for personas, `create_persona`. Insights appear in `cancel_swarm_run_insights` and `cancel_study_insights`. These tools come with the MCPJam connector, the Claude marketplace listing for testing MCP (Model Context Protocol) servers and managing evaluation suites from Claude.